The lbo-model skill, part of the model-builder plugin in Anthropic's financial-services GitHub repository (anthropics/financial-services), guides Claude in completing LBO (Leveraged Buyout) model templates in Excel. Its verification checklist, which is run after the model is complete, opens with formula validation. Claude is told to run this command on the finished workbook:

```bash
python /mnt/skills/public/xlsx/recalc.py model.xlsx
```

The run must return success with zero errors.